Designing the schema for a farm-equipment manual assistant, a developer sketches a many-to-many table: any dealer's Claude organization could pay for several customer records, and any record could draw on several organizations.

Linked billing, in beta on Claude Platform, is stricter. A connection ties one customer's Claude organization to one of the app's user profiles, and both ends are limited. An organization holds only one connection to a given app at a time, and so does each profile. Breaking either limit returns `user_profile_already_linked`.

The start of `error_description` tells which side conflicts. `This organization already has an active connection` points to the organization, and `This user profile already has an active connection` points to the profile that was sent. The error never names the profile holding the connection, so the schema should be one-to-one and the handler shouldn't try to parse out a profile.